**Effort as the first lever on tau2-bench retail**

Effort, a Claude API setting chosen for each request, was the first thing Anthropic's September 6, 2026, `hillclimb` search changed on tau2-bench retail. Dropping Claude Opus 5 from the default to `low`, with prompt caching on, brought cost per task from $0.142 USD to $0.119 USD, 17% less. Pass rate on the held-out tasks did not suffer: 76.0% at the start, 77.2% on the two runs that kept the step, and 77.8% on a later three-run confirmation. Output tokens fell 34% while the call count stayed flat.